**An infrastructure engineer describes a stall:** "Our Claude Managed Agents session runs on a self-hosted environment. A memory-store mount failed on the worker, we fixed the mount, and the session still shows `idle` with nothing happening. What gets it moving?"

**Expert reply:** Send a `user.interrupt`. Against a thread idle with `end_turn` or `budget_reached` that event does nothing, but your case is an exception. When a self-hosted worker fails the work item it claimed, the session sits `idle`, and the interrupt puts that work back in the queue so the next worker claim retries it. In the Python SDK (beta):

```python
client.beta.sessions.events.send(session.id, events=[{"type": "user.interrupt"}])
```

A mount error is just one example of a failed claimed work item.